The Meeting SDK Android Guide in the partner-built Zoom plugin for Claude advises developers to get their first successful meeting join in the default UI. In its ordering, this comes directly after initializing and authenticating the Zoom Meeting SDK. Custom UI is treated as a later and conditional step, worded in the guide as "Move to custom UI only for required UX control." The guide is a file in the anthropics/knowledge-work-plugins repository on GitHub.